# How to Join and Work Within the Claude Partner Network

The Claude Partner Network is Anthropic's program for partners that are building an enterprise AI practice. Anthropic offers these partners three kinds of backing: training, technical support, and co-investment. Anthropic's partners page, at claude.com/partners, gives three entry points for joining, getting partner materials and getting certified, and the right one depends on an organization's situation.

**If the organization wants to join, apply.** Membership in the Claude Partner Network comes through an application. The partners page labels this entry point "Join the network" and gives the instruction "Apply to the Claude Partner Network."

**If the organization already works with Anthropic, log in to the Partner Portal.** The Claude Partner Portal is meant for existing partners. After logging in, they can reach resources, templates and playbooks.

**If someone wants to get Claude certified, go to Anthropic Academy.** Under the heading "Get Claude certified," the partners page sends people seeking certification to Anthropic Academy.

Each entry point calls for a different action. A newcomer to the network applies, an existing partner logs in to the Partner Portal, and a person who wants certification visits Anthropic Academy. Anthropic addresses the program to partners whose customers are asking for an enterprise AI practice, and it describes the training, technical support, and co-investment as the backing for that practice.